The request body is where a user profile ID goes on Amazon Bedrock. When a company offers zero data retention (ZDR) on Claude models, it sends the requests of eligible end customers (its own customers who qualify) to the AWS account that has ZDR. Each of those requests carries the user profile ID of the end customer it's made for. The company starts sending this traffic only after its Anthropic account team confirms that ZDR is on.